**`anthropic.BadRequestError` as an overflow signal in the Claude Cookbook agent loop**

`anthropic.BadRequestError` is the Python SDK exception that the Claude Cookbook's context engineering agent loop catches around its Claude API call. The loop treats it as an exceeded context window or a similar input-too-large error. It sets the `hit_limit` flag to `True` and breaks out of the turn loop, so the session ends gracefully without a crash.

```python
try:
    if betas:
        response = client.beta.messages.create(**kwargs)
    else:
        response = client.messages.create(**kwargs)
except anthropic.BadRequestError as e:
    hit_limit = True
    break
```